Nothing can renew a Claude Enterprise MCP tunnel's server certificate between deleting its setup-created certificate authority (CA) and a passing setup run, and the deletion has no undo. For that reason, setup should follow right away. Docker Compose installs remove the CA files in the deployment directory with `sudo rm data/ca.crt data/ca.key`. A Helm install called `mcp-tunnel` sets four keys of its Secret to null:

```bash
kubectl -n mcp-tunnel patch secret mcp-tunnel \
  -p '{"data":{"ca.crt":null,"ca.key":null,"ca-pending.crt":null,"ca-pending.key":null}}'
```